Model support for the beta MCP connector, which connects the Messages API to remote Model Context Protocol servers, covers twenty model IDs:

- Fable: `claude-fable-5-2`, `claude-fable-5-1`, `claude-fable-5`
- Mythos: `claude-mythos-5-2`, `claude-mythos-5-1`, `claude-mythos-5`, `claude-mythos-preview`
- Opus: `claude-opus-5-6`, `claude-opus-5-5`, `claude-opus-5`, `claude-opus-4-8`, `claude-opus-4-7`, `claude-opus-4-6`, `claude-opus-4-5-20251101`
- Sonnet: `claude-sonnet-5-6`, `claude-sonnet-5-5`, `claude-sonnet-5`, `claude-sonnet-4-6`
- Haiku: `claude-haiku-5-5`, `claude-haiku-4-5-20251001`